# Worked example: finding the bill that an outgoing payment settled

A user of the TRES Finance plugin for Claude Code pastes a transaction hash, names a vendor and asks which bill the payment covers. The `tres-invoice-bill-matching` skill directs Claude through the following sequence.

**Choosing the sub-transaction.** Suppose the transaction has a gas charge, an internal transfer and one payment from the user's wallet to an outside address. Gas and internal transfers are skipped, which leaves the payment. Had several sub-transactions qualified, Claude would list them for the user to pick from. In this example the payment is an outflow with a fiat value of $1,000.

**Filtering bills.** Bills always use the fallback search, so Claude queries `erpBills`. The amount window is ±20% of the fiat value, here $800 to $1,200. The date window is `dateCreated_Range = [tx.timestamp − 60d, tx.timestamp]`, because the skill holds that bills and invoices are issued at or before the payment and never after.

**Handling the vendor.** The name goes into the `freeText` filter. Claude does not compare the recipient's on-chain address with contacts in the ERP (the connected accounting system), since QBO, Xero and NetSuite identify contacts by internal IDs and never by wallet addresses.

**Ranking.** Claude orders the results client-side. Closeness of amount counts first, closeness of date second (favoring the most recent bill before the transaction), and name hits in the `freeText` output last.

**Presenting.** No more than 5 bills appear, numbered with the best fit first. A row gives the confidence tier, dollar amount, vendor name, `billNumber`, due date and `primaryMatchFactors` such as `amount_exact` or `contact_match`.